**Saving every call or using several generator processes in an MCP Inspector load test**

Two load-testing needs tie a run to one particular MCP Inspector client: saving every call, and generating load from multiple processes. The flags for them exist in the CLI only, not in mcpdo or the web client. On an `mcp-inspector --cli` load-test command, saving every call is done with `--output`, and multiple generator processes are requested with `--load-workers`.